**Q: Does the buyer-list skill in anthropics/financial-services work out who to call at every buyer on the list? I figured all three tiers get contact details.**

A: The contact-mapping step, Step 5 of the buyer-list skill in the Investment Banking plugin, covers Tier 1 buyers, the top group that is contacted first. For each Tier 1 buyer it records four items. One is the key decision maker (CEO, Corp Dev head, Partner). Another is relationship status: existing relationship, cold outreach or need introduction. It also captures known preferences or constraints, such as size, geography and structure, and the best approach channel.